Earnings transcripts for the last 2-3 quarters are among the materials collected from a company's own website and investor relations pages, together with investor presentations, press releases and product documentation. Gathering these company-published primary sources is part of Company Research, which is Task 1 of the initiating-coverage skill in the equity-research plugin of the GitHub repository anthropics/financial-services, published by Anthropic.